**`messages().batches()` and its four methods (Anthropic Rust SDK)**

Calling `.batches()` on `client.messages()` gives Rust code a handle to Claude's Message Batches API, which takes a group of message requests as one batch. The handle carries four async methods: `create` submits requests, `retrieve` fetches the batch's current state, `results` reads the outcomes, and `cancel` cancels the batch. The last three take a reference to the batch ID.

```rust
let batches = client.messages().batches();
let batch = batches.create(requests).await?;
let latest = batches.retrieve(&batch.id).await?;
```

Here `client` is the SDK client and `requests` is a collection of batch entries.